A teammate in a support channel asks Claude to see whether `status.example.com` responds, and Claude runs `curl`. That traffic meets Claude Tag's host rules, called domain entries: a matching `allow` entry lets the call go through, while a matching `block` entry causes a refusal. The component that the request travels through is Agent Proxy, the network layer of Claude Tag. The entries themselves live in Claude Tag Bundles and can be managed with the beta Claude Tag API, offered only to Claude Enterprise organizations.